# Worked Example: From a Ticker to Forward P/E with LSEG's `/research-equity`

Suppose an analyst wants a valuation and dividend view on VOD and runs `/research-equity`, a command in the partner-built LSEG Financial Analytics Plugin in Anthropic's `anthropics/financial-services` repository. This walk-through follows the parts of the workflow that bear on estimates, price and valuation.

**Input.** The command has Claude ask for a ticker in IBES ticker format, which is required, and the analyst answers VOD. (AAPL and MSFT are the command's other examples.) The analyst names no forward period, so the default of the next 2 fiscal years applies. Asked about focus areas such as earnings, revenue or dividends, the analyst picks dividends.

**Estimates.** The next instruction is to call `qa_ibes_consensus` with the ticker for FY1 and FY2 estimates, using period type "A" for annual. Four measures are requested: EPS (earnings per share), Revenue, EBITDA (earnings before interest, taxes, depreciation and amortization) and DPS (dividends per share). Claude extracts the median/mean estimate, the analyst count, the high/low range and the dispersion.

**Price.** A later step calls `qa_historical_equity_price` for one year of history. From it Claude computes the YTD (year-to-date) return, the 1Y return, the 52-week range and beta.

**Valuation.** The final step defines the forward price-to-earnings ratio:

```
forward P/E = price / consensus EPS
```

This ratio appears among the report's valuation metrics. Alongside them the analyst receives a consensus estimates table, a historical financials summary, price performance, the macro backdrop and an investment thesis summary.